**Two quick ones: how do I spot Claude Tag's commits in GitHub, and where's the share setting for artifacts it publishes?**

Commits and pull requests from Claude Tag (Claude working in your Slack channels) show the Claude GitHub App, and they link back to the Slack thread behind them, so you can trace a change to the conversation that prompted it. In Slack itself, its posts come from the Claude app.

As for artifacts, there is no share setting to change. Who can open a published artifact follows access to the source channel, meaning the Slack channel it came from. If someone can't open one, look at their access to that channel.